`x-mcp-header`, which marks an MCP tool parameter for mirroring into an HTTP header on the Streamable HTTP transport, is restricted by parameter type in Model Context Protocol proposal SEP-2243 (created 2026-02-04, Final). It MUST only be applied to parameters of the primitive types integer, string or boolean. Parameters of type `number` are not permitted. Integer values MUST lie within the safe range for JavaScript, −2^53+1 to 2^53−1. SEP-2243 is kept as a record of the accepted design, and the current MCP specification is authoritative.